**Which identifier polls a Message Batch?**

*To check on my Claude batch, do I pass one of the `custom_id` values I made up for the requests?*

No. A `custom_id` identifies a single Messages request inside the batch. Polling in the Message Batches API needs the `id` of the batch itself, a value such as `msgbatch_01HkcTjaV5uDC8jWR4ZsDV8d`.

There are two places to get it. The response you receive when you create the batch includes its `id`, so that is a good moment to save it. You can also find it afterward by listing the batches in your Workspace, which in the Python SDK looks like this:

```python
import anthropic

client = anthropic.Anthropic()

for message_batch in client.messages.batches.list(limit=20):
    print(message_batch)
```

Pass the `id` you find to `client.messages.batches.retrieve()`.